Consistency from one use of an Agent Skill to the next is one reason to ship code with the Skill on Claude Platform instead of having Claude write it during each task. Reliability is another, because ready-made code is more dependable than generated code. Two savings complete the case: tokens, as the code need not sit in the context window, and time, as nothing has to be generated. The files that deliver these four benefits are called utility scripts, and they are worth providing even for code that Claude is able to produce.